Customer-owned storage, the use of your own bucket for Enterprise Frontier Safeguards (EFS, in beta), needs Anthropic Human Review to be off. As a result, reviewing Safety Cases falls to people at your organization. A team setting up EFS on Claude Platform on AWS should therefore include reviewers who will handle Safety Cases after setup.